**An update event for one of our Claude Code Review repos has no status. Should I treat the repo as disabled?**

No. The `claude_code_review_repository_updated` activity, returned by the Compliance API's `GET /v1/compliance/activities`, records that a Claude Code Review repository configuration was updated, and its `status` field is optional. When present, `status` is the configuration's status after the change, either "active" or "disabled". It is absent when the change did not set a status, so a missing value doesn't tell you that the repository was disabled. The activity identifies the configuration through `config_id`, `repo_name` and `repo_owner`. Another optional field, `trigger_mode`, gives the updated trigger mode, the setting for when code review is triggered.